A C# homework-grading sandbox gives its Claude agent a bash tool and a list of packages. Having upgraded to C# SDK v13 (API version `2026-10-21`), the developer assumes that two missing enum names were deleted like the other single-member ones and starts removing the code that uses them.

These two were renamed, not removed. Version 13 turns only `required` one-value properties into constants. An optional property keeps an enum, and `BetaManagedAgentsGlobToolConfigParams.Type` is one example. Two enums of optional beta properties have new names:

| v12 name | v13 name |
| --- | --- |
| `BetaManagedAgentsBashToolConfigParamsType` | `Anthropic.Models.Beta.Agents.Type` |
| `BetaPackagesType` | `Anthropic.Models.Beta.Environments.Type` |

The developer should restore the code and replace each old name with the new one. Both enums are now called `Type`, and the namespace, `Agents` or `Environments`, tells them apart.